**Putting Fibery data to work**

The Fibery plugin listing in the Claude marketplace says Claude can act on the data held in a Fibery workspace. It names four tasks: drafting release notes from what shipped that month, writing a client update from open tasks, turning meeting notes into assigned tasks, and updating a hundred records at once. The plugin connects Claude to the user's workspace on Fibery, a modular work platform.